**Q: I manage a business with several stores and a big staff. Has anyone at that scale tried Claude Duet, and what for?**

One early tester fits that description. Amin owns Shahs of Kabob in South Florida, a business with about 110 employees, and he was among the small business owners and entrepreneurs whom Anthropic gave early access to Claude Duet, the app where Claude works as a proactive agent. According to Anthropic, Amin used Claude Duet for accounting, customer support, and marketing, and he worked through his invoices store by store. Anthropic quoted his summary of the experience: "It brings it all together. I don't need to open up 100 tabs."